A lab-automation developer added a tool that lets Claude message the researcher during long simulations. Most updates now arrive, but an occasional one is still missing, and she wonders whether her integration is broken.

It may be working as designed. With async tools on the Claude Messages API, slow calls are answered as `"running"` and completed later, and Claude calls the `wait` tool to pause for results. Two measures help an application receive Claude's reply or report: a tool that sends the user a message, and the text Anthropic recommends for answering a wait call. Both raise the odds without giving a guarantee. Claude can still write text and then call `wait`, and on some models that text can arrive as a `thinking` block, empty at the default `thinking.display`.

The recommended wait-answer text helps less on Claude Fable 5 than on the other models. Her interface should allow for a missing report.